**Q: How do I see what my agent says and which tools it tries while it runs, and still get the final result?**

With the Claude Agent SDK for Python, iterate over `query` and match on message type. The `run_review` runner in the Claude Cookbook's scheduled repository reviewer does this. `AssistantMessage` carries content blocks, where `TextBlock` holds prose and `ToolUseBlock` names a tool the agent reached for. The final `ResultMessage` supplies `session_id`, which the next run resumes, and `structured_output`, the schema-validated reply. A condensed version of that loop follows.

```python
tools_attempted = []
async for message in query(prompt=prompt, options=options):
    match message:
        case AssistantMessage(content=blocks):
            for block in blocks:
                match block:
                    case TextBlock(text=text):
                        print(text.strip())
                    case ToolUseBlock(name=tool_name):
                        tools_attempted.append(tool_name)
        case ResultMessage() as result:
            session_id = result.session_id
            payload = result.structured_output
```

The real runner also caps each printed block and keeps the payload only when it is a dict.